**Q: Group spend logging is set up on our Claude apps gateway. How do I get per-group totals? I assume the gateway saves the records for later.**

It doesn't store these events, so keep them in your own log pipeline. The gateway's audit log has a `spend.metered` event for each request that counts toward spend:

```json
{"ts":"2026-11-12T12:42:56.799Z","evt":"spend.metered","request_id":"d4be8cb3-143f-430c-9898-bbe6c7129127","sub":"robin-0001","billing_group":"payments","model":"claude-opus-4-7","input_tokens":100000,"output_tokens":20000,"cache_read_input_tokens":0,"cache_creation_input_tokens":0,"cents":100}
```

Add up `cents` for each `billing_group` value. That field is the gateway's estimate of the cost in US cents, so this event adds $1 to `payments`. The event also records the request ID, the developer's `sub` (their stable identity provider user ID), the model, and token counts. Logging by group needs Claude Code v2.1.327 or later on gateway replicas and developers' machines.